Halfway through a sprint, a Ruby developer at a ticketing company starts an adapter class. The venue's seating system already publishes its operations as tools on an MCP server, and he plans to translate each one into something that Claude's tool loop can execute.

He can delete the adapter. The Ruby SDK includes the tool runner (beta), a helper that calls the Claude API, executes the tools Claude requests and returns the results until Claude stops calling tools. It can also turn an MCP server's tools into runner tools, so no hand-written bridge between MCP and the runner is needed.

The same conversion exists in all seven SDKs that have the runner: Python, TypeScript, Java, Go, Ruby, PHP and C#. Rust is outside that group, and a Rust agent uses the manual loop.